# Design note: tracing Claude calls in our Java and C# services

**Goal.** Both services call Claude through the Anthropic SDK, and we want those calls visible in our observability platform by means of OpenTelemetry.

**Who delivers the data.** The Anthropic SDK produces its spans (trace records of its work) inside each service. Each service's own OpenTelemetry exporter carries them onward to the observability platform. Exporter setup therefore belongs to each service.

**Platform coverage.** OpenTelemetry tracing with the Anthropic SDK is stable on the Claude API and Microsoft Foundry. On AWS it is stable for Amazon Bedrock, Amazon Bedrock (bedrock-runtime) and Claude Platform on AWS. For Claude Models on Google Cloud, the Anthropic managed and Google managed variants are both stable.

**Java service.** It builds with Maven and has never used OpenTelemetry. The Anthropic dependency has to be no lower than 3.27.0:

```xml
<dependency>
    <groupId>com.anthropic</groupId>
    <artifactId>anthropic-java</artifactId>
    <version>3.27.0</version>
</dependency>
```

The Gradle equivalent would be `implementation("com.anthropic:anthropic-java:3.27.0")`. Because OpenTelemetry is new here, we also add `io.opentelemetry:opentelemetry-sdk` and `io.opentelemetry:opentelemetry-exporter-logging`, taking whichever version is latest on Maven Central for both.

**C# service.** It already uses the OpenTelemetry SDK, so one command is enough:

```bash
dotnet add package Anthropic
```

A C# application with no OpenTelemetry SDK would additionally run `dotnet add package OpenTelemetry.Exporter.Console` to get a console exporter that prints spans.

**Rollout.** The Java service prints spans to the console first. We then replace its console exporter with an OTLP exporter aimed at our platform.